`login()` is the first of two calls that launch a Chat or ZVA channel in the Zoom Contact Center Android SDK. The lifecycle guide in the partner-built Zoom plugin, found in Anthropic's knowledge-work-plugins GitHub repository, groups Chat and ZVA together as one launch case and gives them the same sequence: `login()` runs first, and `fetchUI()` follows it.

```
login()
fetchUI()
```